**After I update a Managed Agents session, do I just get an OK back, or the session itself?**

You get the session. A successful call to the Claude API's beta Update Session endpoint (`POST /v1/sessions/{session_id}`) responds with HTTP 200 and a `BetaManagedAgentsSession` object.

Anthropic's example response has these top-level fields: `id`, `agent`, `archived_at`, `async_tools`, `budget`, `created_at`, `environment_id`, `metadata`, `outcome_evaluations`, `resources`, `stats`, `status`, `title`, `type`, `updated_at`, `usage`, `vault_ids` and `deployment_id`. There, `type` has the value `"session"`.

You can use the response to confirm a change. After renaming a session, for instance, check `title`; after replacing its tools, look at `tools` inside `agent`.